A front-end engineer needs to change the main blue on a Claude for Manufacturing report page and dreads hunting through every component for hard-coded color values.

The plugin's artifact style avoids that hunt. Every color and font is a CSS custom property, called a design token, and components never carry a literal hex value. One override point therefore recolors the whole page correctly. The hex value lives in the token definition, and a component refers to the token by name:

```css
:root {
  --paper-raised: #FFFFFF; /* card surfaces sitting on --paper */
  --line: #D6D9DD;         /* hairline borders and rules */
  --accent: #1F5C8B;       /* primary accent, drawing blue */
}
.panel {
  background: var(--paper-raised);
  border: 1px solid var(--line);
}
```

The engineer changes `--accent` where it is defined, and every component that uses the token follows.